Soon after registering an AWS key with the Claude API, an infrastructure engineer realizes that she entered the wrong access role. No workspace has been attached to the key yet.

She is still in time to fix it with the Claude API's Update External Key endpoint, `POST /v1/organizations/external_keys/{external_key_id}`. Its `provider_config` body parameter holds the KMS provider identity and auth coordinates of the external key config. The parameter is optional and can be an `AWSExternalKeyConfig`, a `GCPExternalKeyConfig`, an `AzureExternalKeyConfigParam` or null; for her key, the AWS shape is the relevant one.

The window closes when any workspace references the config. From then on `provider_config` cannot be changed, since existing encrypted data needs the config for decryption. Had this been a Google Cloud key, its provider and `key_name` would have been unchangeable from the start.